Naming matters when you create an IAM role that needs an Enterprise Frontier Safeguards (EFS) bucket on Amazon S3 for Claude. Calling your Terraform runner something like `anthropic-efs-deployer` would get it refused by the bucket policy. The policy admits that prefix only for pathless roles in the same AWS account as the bucket where the prefix is followed by the 20-character digest used in the setup's role names and a hyphen. All other roles starting that way are denied, so keep the string `anthropic-efs-` out of both the name and the path of your own roles.